A team running a sports trivia bot wants search results trimmed before Claude reads them. Their configuration has collected several model names and tool versions over time, and they need to know which combinations do the trimming.

The Claude API feature is dynamic filtering, in which Claude writes and executes code to filter search results before they reach the context window. Two conditions apply. The tool version must be `web_search_20260209`, `web_fetch_20260209` or later, which includes `web_search_20260318` and `web_fetch_20260318`. The model must be Claude 4.6 or later, and the Fable and Mythos models are included. For each bot configuration, the team checks both the date in the tool's `type` and the model. A configuration that still uses `web_search_20250305` gets web search without dynamic filtering, so its tool version needs to move forward.